**I've got a long run of related tasks, and I'm tired of juggling a separate chat for each. Does Claude Code have something where I talk to Claude in one place and it manages the pieces?**

Look at Projects, keeping in mind that the feature is in public beta. With Projects in Claude Code, you keep one ongoing conversation, and Claude coordinates a stream of related work from it. The tasks don't all pile into that conversation: Claude runs each one in a separate session, and such a session is called a thread. Since a Claude Code session has its own independent context window, the tasks are kept apart from each other while the coordination stays in the one conversation you return to.